**Can someone show the full chain of builders for structured outputs with a raw schema in the Claude Java SDK? I keep losing track of what wraps what.**

Work from the inside out through three builders. Your `JsonOutputFormat.Schema` goes into a `JsonOutputFormat`, the format goes into an `OutputConfig`, and the config goes into `MessageCreateParams`. An `AnthropicClient` from `AnthropicOkHttpClient.fromEnv()` then sends the finished params with `client.messages().create(createParams)`.

```java
AnthropicClient client = AnthropicOkHttpClient.fromEnv();

OutputConfig outputConfig = OutputConfig.builder()
    .format(JsonOutputFormat.builder().schema(schema).build())
    .build();

MessageCreateParams createParams = MessageCreateParams.builder()
    .model(Model.CLAUDE_OPUS_5_6)
    .maxTokens(1024)
    .outputConfig(outputConfig)
    .addUserMessage("Summarize this ticket: the export button times out.")
    .build();

var message = client.messages().create(createParams);
```

Here `schema` is the object you built earlier with `JsonOutputFormat.Schema.builder()`. The schema-conforming JSON arrives in the response's text content block.